# Timeline: Ordering Calls Across a Zoom Video SDK Session on Windows

Three of the eight items in the pre-deployment production checklist of the Zoom plugin's Video SDK Windows guide (in anthropics/knowledge-work-plugins) are about when something happens. Those three are audio, video and cleanup. The other five are memory, threading, disposal, frame rate and error handling. Laid out across the life of a session, the timing rules read as follows.

**Before joining.** The app sets `audioOption.connect = false`. The guide's stated reason is that `audioOption.connect = true` during join may let audio connect before the session is fully established, and the app could then miss early audio callbacks.

**When the session is joined.** The `onSessionJoin` callback is the place to start audio. The guide's Win32 version of this step is:

```cpp
void CustomZoomDelegate::onSessionJoin() {
    if (m_pManager) {
        // Now safe to connect audio
        IZoomVideoSDKAudioHelper* audioHelper = m_pManager->GetSDK()->getAudioHelper();
        audioHelper->startAudio();
    }
}
```

**When a user joins or video status changes.** Video subscription has to wait for `onUserJoin` or `onUserVideoStatusChanged`, and the checklist says to subscribe only after one of them. In the guide's review, all the Windows samples followed this pattern correctly.

**When the app closes.** `LeaveSession` is called first, and `Cleanup` follows it. The review found that every sample already did its resource cleanup in a form closing or window closing handler, and it marked that pattern as correctly followed.